**Q: A deploy went wrong around 14:00 UTC and I want to see the Claude cost spike hour by hour. Which bucket width do I pass?**

The legacy cost endpoint can't show that. `/v1/organizations/cost_report`, part of Anthropic's legacy Usage and Cost API, offers one time bucket (the fixed interval that data is aggregated into): `1d`. Timing limits it further. A UTC day appears only after it has ended, so today's incident isn't in the report yet, and the most recent day returned can still be incomplete when it first shows up. For an hourly view, look at tokens instead of cost: the usage endpoint, `/v1/organizations/usage_report/messages`, accepts `bucket_width=1h` and `bucket_width=1m` as well as `1d`.